Moving a C# service from the Claude API to another platform can change how it should recover from refusals. If the destination is Claude Models on Google Cloud (Anthropic managed), the server-side beta parameter `Fallbacks` remains documented there in both its `"default"` and array forms. For any other destination, neither form is documented. The Anthropic C# SDK's answer there is the platform client's `Handlers` property, illustrated here on `AnthropicClient`:

```csharp
new AnthropicClient { Handlers = [new BetaRefusalFallbackHandler { Fallbacks = [new("claude-opus-4-8")] }] }
```

That handler, `BetaRefusalFallbackHandler`, is off limits when a `claude-sonnet-5-5` request includes `between_tools`.